In Anthropic's product-legal plugin (claude-for-legal repository), the `cold-start-interview` skill asks "What's your framework?" during Part 2. Claude is to find out whether counsel has categories that every launch is checked against, such as contractual, privacy, IP and regulatory. It also asks whether review is a formal sign-off or advisory, and whether the output is a memo, a ticket comment or a Slack thread. The answers feed the plugin's `/launch-review` skill, where the categories become the section headings of every launch memo.